**I've heard developers don't have to configure anything to get Code Review and that it's all on the admin. True? What does the admin do?**

True. Setting up Code Review, Claude Code's multi-agent reviewer for pull requests (PRs), is an admin task with three steps: enable Code Review in the Claude Code settings, install the GitHub App, and select the repositories where reviews should run. Once it is enabled, reviews run automatically on new PRs, and developers need no configuration of their own. The feature is generally available for Team and Enterprise plans.